Changing the address that receives Claude Managed Agents (beta) webhooks takes three actions: create a second endpoint for the new URL with matching event types, remove the original, and put the second endpoint's own signing secret into `ANTHROPIC_WEBHOOK_SIGNING_KEY`. Redirecting from the old URL doesn't work. The very first redirect response switches the endpoint to `disabled` immediately, and its `disabled_reason` reads `auto-disabled: endpoint URL returned a redirect (3xx)`.